Can a Rust program use the Anthropic SDK to convert types from its own Model Context Protocol (MCP) client? It can't, because that SDK lacks the conversion functions, called client-side MCP helpers, that the Go, Java, Ruby, PHP, C#, TypeScript and Python SDKs provide. What Rust can do is have the Messages API connect to a remote server and expose its tools to Claude. That path is the MCP connector, currently in beta, and it is turned on by filling in the `mcp_servers` parameter on the request.